**Cross-region inference (CRIS) and Claude profile prefixes**

Cross-region inference, abbreviated CRIS, is the AWS mechanism that routes a Claude request on Amazon Bedrock according to the prefix of its inference profile ID. Anthropic lists five prefixes for the `bedrock-runtime` endpoint: `global`, `us`, `eu`, `jp` and `au`. The prefix has an effect on pricing as well as on routing. Support is per model, so a prefix that is valid for one Claude model may be missing for another. Claude Opus 5.5 takes all five, for instance, while Claude Opus 5.6 takes only `global` and `us`.